**Our Claude Tag bundle has path limits, so S3 copies and batch deletes through the self-hosted Agent Proxy stay inside those paths, right?**

No, there's a gap there. A Claude Tag bundle's path limits don't check which object an S3 copy reads from, and they don't check which objects a batch delete removes.

To have the self-hosted Agent Proxy refuse S3 copies and batch deletes, turn on the `storage` type of block for dangerous cloud calls. Blocks are set with the `SELF_HOSTED_AGENT_PROXY_BLOCK_DANGEROUS_CLOUD_CALLS` environment variable, which takes `all` or a list of types. They're off by default and best effort, so the permissions of the proxy's AWS identity remain the real limit. Grant S3 access per bucket and prefix.